**Message loop checks for video frames and slow callbacks**

The Windows message loop guide in the Zoom plugin (anthropics/knowledge-work-plugins) ties two further Zoom Windows SDK problems to the message loop, the code that processes the Windows messages carrying SDK callbacks. For an app that gets no video frames, it says to check the message loop in the main application loop. For callbacks that arrive late, it says to ensure message processing is frequent enough.